The `retrieve`, `update`, `delete` and `archive` methods of `client.beta.vaults.credentials` act on one credential in a beta Managed Agents vault. In the Anthropic TypeScript SDK their first argument is `credentialID`, not `vaultID`. The first three use GET, POST and DELETE on `/v1/vaults/{vault_id}/credentials/{credential_id}`, and `archive` uses POST on the `/archive` subpath of that path.

```
client.beta.vaults.credentials.retrieve(credentialID, { ...params }) -> BetaManagedAgentsCredential
client.beta.vaults.credentials.update(credentialID, { ...params }) -> BetaManagedAgentsCredential
client.beta.vaults.credentials.delete(credentialID, { ...params }) -> BetaManagedAgentsDeletedCredential
client.beta.vaults.credentials.archive(credentialID, { ...params }) -> BetaManagedAgentsCredential
```